Take a reporting tool whose settings offer nothing but a field for a key, or a background job whose platform lacks an identity provider. To let either one manage or report on a Claude Console organization, give it a stored secret that belongs to the organization rather than to an individual. That secret is the Console Admin API key.